Why would one version of a Go module cause no checksum trouble in a `limited` Claude Managed Agents (beta) sandbox while a newer version fails? If the module, or a dependency, lives on a host that Anthropic's well-known public list omits, only versions already written in `go.sum` skip the lookup. Any other version triggers one, and Go cannot record the module because the answer is a 404 from `sum.golang.org`. The download can fail separately, since `proxy.golang.org` hands out only previously cached versions of these modules.